People may be able to open a Claude artifact through the folder it sits in, or through a folder higher up, even when the artifact has no sharing of its own with named users, its organization or link holders. The Compliance API activity feed (GET `/v1/compliance/activities`) reports only the artifact's own audience in this field, so that situation appears as an `audience` array with no entries on the `claude_artifact_sharing_updated` activity.